An image that a member attaches from a connector, and that's stored as a file, can be reviewed by the organization's AI security server. So can attachments in a project or a chat, with unified Claude experience chats included, and this holds in Claude Desktop and the mobile apps too. Exceptions exist, such as text or code files that the app reads itself and the new version of projects, and unlisted kinds of upload may go unchecked. These uploads define much of the scope of file checks, a Claude Enterprise beta within Inference hooks.